A custom hillclimb adapter is a function that reads whatever eval data exists and returns a dict matching the hillclimb state schema (v2). It is needed when the data is not laid out like `.claude/hillclimb/<flow>/`. The returned dict, called `state` here, is passed straight to the renderer:

```
render.render(state)
```

The script `build-report.mjs` contains the one-liner for this call.